`anthropic-java-example/` is a directory in the anthropics/anthropic-sdk-java repository that the SDK's code generator never modifies. Most of the Anthropic SDK for Java is generated code, but all files in this directory can be freely edited, and new files can be added to it. The Gradle command for running an example is:

```sh
# Run an example
$ ./gradlew :anthropic-java-example:run
```